**Q: If I hand the Claude for Manufacturing plugin a defect, will it just tell me what caused it?**

Not as a single verdict. The plugin, published in Anthropic's claude-plugins-official GitHub repository, includes a skill called root-cause-capa for root cause analysis and CAPA (corrective and preventive action). That skill instructs Claude to return ranked candidates, each listed with the evidence that supports it and the evidence that contradicts it. Its rule is that the output is always "ranked candidates with supporting and contradicting evidence," never one unqualified answer. You should expect an ordered list of possible causes with the for and against laid out, rather than one line naming the cause.